Margin movement in an earnings update is explained with a short list of drivers under a four-quarter table of gross, operating and net margin, whose year-over-year column is in basis points (bps):

```
Key Drivers:
+ [Positive driver 1]
+ [Positive driver 2]
- [Negative driver 1]
- [Negative driver 2]
```

The same page discusses gross margin trends, operating margin, below-the-line items like interest and tax, and adjusted versus GAAP earnings per share. In the earnings-analysis skill's template from Anthropic's anthropics/financial-services repository, the table is Margin Analysis and the one-page part is Profitability Analysis.